**Multi-beta syntax across the Claude SDKs**

The `betas` input of the Claude SDKs accepts several beta names, each identifying an experimental Claude API feature. Every name is listed separately, in the syntax of the language:

| Language | Code |
| --- | --- |
| Python | `betas=["feature1", "feature2"]` |
| TypeScript, Ruby | `betas: ["feature1", "feature2"]` |
| PHP | `betas: ['feature1', 'feature2']` |
| C# | `Betas = ["feature1", "feature2"]` |
| Go | `Betas: []anthropic.AnthropicBeta{"feature1", "feature2"}` |
| Java | `.addBeta("feature1").addBeta("feature2")` |
| Rust | `.betas(["feature1", "feature2"])` |

The names `feature1` and `feature2` stand in for the real beta names of the features being enabled.